**Where an organization's Claude Code managed settings live in TypeScript**

An organization that wants to read or change its Claude Code managed settings from TypeScript works with endpoints under `/v1/organizations/claude_code/managed_settings/`. Three kinds of settings sit there: the configuration, the settings for individual RBAC (role-based access control) groups, and the RBAC group default. The Anthropic TypeScript SDK exposes them as `configuration`, `rbacGroups` and `rbacGroupDefault`, all reached through one beta namespace, `client.beta.organization.claudeCode.managedSettings`.

```typescript
const managedSettings = client.beta.organization.claudeCode.managedSettings;

await managedSettings.configuration.retrieve({ ...params });
await managedSettings.rbacGroups.list({ ...params });
await managedSettings.rbacGroupDefault.retrieve({ ...params });
```